**Troubleshooting: a blocked prompt returns an empty string (Claude Agent SDK, Python)**

**Symptom.** A `UserPromptSubmit` hook rejects a prompt, but `ResultMessage.result` is empty and your application has no rejection text to show.

**First, confirm the wiring.** The callback should have the form `async def my_hook(input_data, tool_use_id, context)`, the signature that all hook types use, and should read the text from `input_data["prompt"]`. A `tool_use_id` of `None` is normal for this hook. It returns `{}` to allow and `{"decision": "block", "reason": "..."}` to block. Registration uses `HookMatcher`, imported from `claude_agent_sdk`:

```python
ClaudeAgentOptions(hooks={"UserPromptSubmit": [HookMatcher(hooks=[my_hook])]})
```

The missing `matcher` argument is not a mistake. The hook fires for every prompt, so no tool name exists to match.

**Cause.** As of March 9, 2026, the block reason from a `UserPromptSubmit` hook did not surface in `ResultMessage.result`; callers received an empty string even when the wiring was correct.

**Fix.** Move the check into a plain function that returns a tuple of `(allowed, message)`, and call it before starting the client:

```python
import re

def has_dollar_amount_check(user_input: str) -> tuple[bool, str | None]:
    if re.search(r"\$\d+", user_input):
        return True, None
    return False, "Please include a dollar amount."

allowed, rejection = has_dollar_amount_check(msg)
```

When the pattern matches, the function yields `(True, None)`; otherwise the second element holds the text for the user. If `allowed` is false, show `rejection` and return from your run function. The wording of the rejection now belongs to your code, and a reader can see the rule in the run function instead of finding it on the options object.